An administrator who looks after Claude for a logistics company gets a message from the marketing manager: "I saved my launch design steps. How do I get them to my two colleagues, or to everyone?"

The saved steps are a skill, a process written down for Claude, and skills can be shared under certain conditions. The company has to be on a Team or Enterprise plan, and skill sharing must not be off for the organization. Then the manager has two routes. She can share the skill with specific people, such as her two colleagues. She can also publish it to the organization, but only if the admin allows it.

The administrator adds one more point for the colleagues: each person the skill is shared with turns it on before the first use. They will get it view-only.